A yoga studio owner wants to run live online classes from her own website. She needs students to see the instructor large on screen, mute themselves, blur out messy living rooms with a backdrop, and follow a shared slide, and she asks her developer how much of that has to be built by hand.

According to the pre-built video UI guide in the Zoom plugin (in the partner-built folder of Anthropic's knowledge-work-plugins repository), the Zoom Video SDK UI Toolkit ships these pieces ready-made. Its video grid offers gallery and speaker views and switches between them automatically. Audio controls cover mute and unmute, device selection and background noise suppression. Video controls cover camera on and off, device selection and virtual backgrounds. Screen sharing lets a user share a screen or a window, with annotation support. The developer gets all four without writing custom interface code.